**Q: I believe the URL check in the claude-for-financial-advisors repo runs on PRs that change `.mcp.json`, and the other checks are mine to do by hand before pushing. True?**

True. The `check-mcp-urls` workflow probes every connector URL on pull requests that touch `.mcp.json`, the file where the plugin's connectors are declared. Separately, the contributing guide for Anthropic's repository asks you to confirm two things before pushing. These three files must be valid JSON:

```
.claude-plugin/plugin.json
.claude-plugin/marketplace.json
.mcp.json
```

Any relative paths referenced from a `SKILL.md`, the file that defines a skill, must also exist.